"The answers are vague, and it mixes up my instructions with the pasted listing," says Amara, who drafts property descriptions for a real estate agency using an internal tool built on Claude. Her fix so far has been to repeat herself in capital letters.

The "Prompt engineering techniques" module in Claude Academy's course "Claude with Google Cloud's Vertex AI" is aimed at writing better prompts. It opens with a lesson called Prompt engineering and continues with four techniques, each in its own lesson:

- Being clear and direct
- Being specific
- Structure with XML tags
- Providing examples

Amara can turn to the first two lessons for her vague results, to "Structure with XML tags" for organizing a prompt that holds both instructions and a listing, and to "Providing examples" for showing sample descriptions. The module finishes with a quiz on prompt engineering techniques.